An on-call engineer at a travel-booking company, Yuki, keeps getting reports that the itinerary agent failed partway through a request. The agent runs on the Claude Agent SDK, and a teammate has wrapped it in home-made code that writes loose text lines to a file. She wants searchable records of what happened, one per occurrence.

OpenTelemetry log events provide that. They are structured records for each prompt, API request, API error, and tool result, emitted by the Claude Code CLI that the SDK runs. Yuki enables them with `OTEL_LOGS_EXPORTER`, set to `otlp`, together with `CLAUDE_CODE_ENABLE_TELEMETRY=1`.

```bash
export CLAUDE_CODE_ENABLE_TELEMETRY=1
export OTEL_LOGS_EXPORTER=otlp
export OTEL_EXPORTER_OTLP_PROTOCOL=http/protobuf
export OTEL_EXPORTER_OTLP_ENDPOINT=https://collector.example.com:4318
```

Log events work without `CLAUDE_CODE_ENHANCED_TELEMETRY_BETA`, which only the beta traces signal requires.